Ask when something should take effect and the choice among Claude Code features narrows. Content that belongs in every session calls for always-on context, such as CLAUDE.md. A capability needed only sometimes fits an on-demand feature, like a skill started by the user or by Claude. Automation tied to a particular event belongs in the background, for example a hook. This spread exists because each Claude Code extension plugs into its own part of the agentic loop.